**We build our own BI dashboards. Can I pull Claude adoption numbers into them with code instead of copying from the admin screens?**

Yes, if your organization is on a Claude Enterprise plan. The Analytics API offers programmatic access to the usage and engagement metrics shown in Claude's analytics dashboard. It serves the same metrics, and it's meant for feeding your own dashboards or reporting tools. Chat, Claude Code, and Claude Cowork data are all available through it. Before you start, your organization's Primary Owner needs to enable the Analytics API and create a key with the `read:analytics` scope, since no other role can do either.